**Q: Want to give my agent the browser toolset only later in the run. `addTools()`?**

That method won't do it. In the Anthropic TypeScript SDK, runnable toolsets, such as a browser or computer toolset, can't be added with `BetaToolRunner.addTools()` or removed with `removeTools()`, the two methods that send tool changes as messages under the `inline-tools-2026-09-15` beta.

You have two options. One is to build a new runner with `anthropic.beta.messages.toolRunner()` and the toolsets you want. The other is to change them with `setMessagesParams()` on a run created with `thread: false`, which sends the whole history with every request. Changing `tools` through `setMessagesParams()` misses the prompt cache.